**Q: Newer means longer output, right? I expect Sonnet 5.6 and Fable 5.2 to be among the models that can write 300k tokens.**

A: They aren't on that list, and neither is Claude Opus 5.6. Output of up to 300k tokens is a beta feature of the Message Batches API, enabled with the `output-300k-2026-03-24` beta header. The supported models are:

- Claude Opus 4.6, 4.7, 4.8, 5 and 5.5
- Claude Sonnet 4.6, 5 and 5.5
- Claude Haiku 5.5

The max output listed for Claude Opus 5.6, Sonnet 5.6 and Fable 5.2 is 128K tokens, the synchronous Messages API limit. For longer single outputs, send a batch request to a supported model with the header.